**Claude Desktop on 3P with Bedrock: can our OIDC token go straight to AWS?**

No. Amazon Bedrock itself does not accept the token from your identity provider. To use `inferenceIdpOidc` (the OpenID Connect identity provider object, available since version 2.7032.0 and used when `inferenceCredentialKind` is `external-idp`) with Bedrock, you need two more settings:

1. Set `inferenceBedrockBaseUrl` to a proxy that checks the token.
2. List your models in `inferenceModels`.

The user's token reaches the proxy as the Bearer credential. Make sure the proxy checks the token's audience (`aud`), because without that check it accepts any token from your tenant.